The bus-fleet maintenance tool that a transit contractor is building lives entirely in AWS. Two developers on the project disagree about the model string for Claude Fable 5.2: one has written `claude-fable-5-2`, and the other has a longer value with dots in it.

Each string is right for a different route, because AWS offers Claude Fable 5.2 in two ways.

| Route | What identifies the model |
| --- | --- |
| Claude Platform on AWS | `claude-fable-5-2` |
| Amazon Bedrock | an inference profile ID, such as `global.anthropic.claude-fable-5-2` |

Amazon Bedrock adds a second condition: Claude Fable 5.2 is served there on the `bedrock-runtime` endpoint only. The team therefore picks the route first. On Claude Platform on AWS they use the short ID. On Amazon Bedrock they pair `bedrock-runtime` with the inference profile ID.